**Is the Claude Managed Agents built-in toolset all-or-nothing? This job needs to fetch web pages, but it has no use for search or bash.**

It isn't. `bash`, `web_fetch` and `web_search` are separate tool names, and each can appear in the `configs` array of the `agent_toolset_20260401` entry with its own `enabled` value. For your job, the entry in the `tools` array of `POST /v1/agents` (beta header `managed-agents-2026-04-01`) looks like this:

```json
{
  "type": "agent_toolset_20260401",
  "default_config": { "enabled": true, "permission_policy": { "type": "auto" } },
  "configs": [
    { "name": "bash", "enabled": false },
    { "name": "web_fetch", "enabled": true },
    { "name": "web_search", "enabled": false }
  ]
}
```

Enabling `web_fetch` fits here because the job calls for the web. For a general-purpose or open-ended job, keep both web tools off.